**Our collector returns a detailed JSON error body when it rejects something. I expected to see it in the Claude API's telemetry destination test result, but all I got was a status code. Where's the rest?**

It isn't included. When a test through `POST /v1/organizations/telemetry_destinations/{destination_id}/test` fails, the `error` message never contains the destination's response body. It also never contains any header value, a network address, or TLS details.

What you get is a description of why the test span was not delivered, plus the HTTP status code if the destination returned one, such as `HTTP error (status 403)`. A TLS problem may show up as `TLS failure`, without further TLS specifics.